Details disappear when Claude Code frees up context space by compaction, the process of summarizing older parts of a conversation. A script can act first, copying the full transcript to a file, extracting important decisions or code snippets, or logging milestones for later review. Setting `"matcher": "auto"` targets automatic compaction, while `"matcher": "manual"` targets compaction the user triggers. The hook event that runs such a script ahead of compaction is PreCompact.